**Q: I'm pretty new to all this. A coworker mentioned something called "quick entry" for Claude over lunch, and I couldn't tell whether it's a separate app or part of something I already have on my MacBook. What does it belong to?**

Quick entry is a feature of Claude Desktop on Mac, so the product to look at on your MacBook is Claude Desktop. The Claude Help Center covers the feature in "Use quick entry with Claude Desktop on Mac," which is in the General group of the Claude Desktop collection. If Claude Desktop isn't on your Mac yet, the same group has an article called "Install Claude Desktop."